**Filtering Managed Agents sessions by one or several statuses**

A session list can be cut down to sessions that are `idle`, `running`, `rescheduling` or `terminated`. For a single status, send the value once; for several, send the parameter once per value, and a session that matches any of them is returned. In the Managed Agents beta of the Claude API, this filter on `GET /v1/sessions` (List Sessions) is the array query parameter `statuses[]`.

```
GET /v1/sessions?statuses[]=rescheduling&statuses[]=terminated
```